A compile error and a callback that is never called point to different delegate faults in a Zoom Video SDK app on Windows. The compile error comes from leaving out a pure virtual method, while the uncalled callback comes from declaring a method with the wrong signature. Methods with nothing to do still need to exist, with empty bodies. The Zoom plugin for Claude gives this guidance for classes that derive from `IZoomVideoSDKDelegate`, the SDK's callback interface.